`content=` is the argument that carries raw payloads on the low-level request methods of the Anthropic Python SDK v1: `client.get`, `client.post`, `client.put`, `client.patch` and `client.delete`. It takes bytes, and it also accepts iterators for streaming uploads. In `0.x`, bytes could be passed as `body=` with a deprecation warning, but in v1 `body=` is always JSON-serialized.

```python
client.post("/v1/example", content=b"raw payload", cast_to=httpx2.Response)
```